A project in Claude Cowork can be created from a parent folder that holds individual campaign folders, for example from Campaigns rather than from Campaigns / Spring-Launch. Set up this way, the project keeps the brief template and the brand voice attached. It is recommended for people who start new campaigns regularly and build briefs for them with Claude.